**Q: I just cloned anthropics/oncall-kit and found `templates/lessons.md`. What is it for, and who is supposed to write in it?**

In Anthropic's On-Call Kit, which puts Claude in a team's incident channel, `templates/lessons.md` is the template for "the living incident log." Three parties maintain that log. Phase 1 of `oncall-setup` seeds it from your team's incident history, so the log starts with your own past incidents. From then on, rule 8 of the kit's `CLAUDE.md` has Claude append to it after every incident without asking. Humans do the pruning, and they may remove entries whenever they like. The kit is a reference implementation that is not maintained and does not accept contributions.